Rashid runs unattended overnight agent jobs for a platform team. He has been killing processes by hand when a job fans out into too many helper agents.

The Claude Agent SDK can cap the growth of subagents, the separate agent instances that Claude spawns, in three ways:

* **Depth** of nesting: `CLAUDE_CODE_MAX_SUBAGENT_SPAWN_DEPTH`, an environment variable set through the `env` option.
* **Concurrency**, or how many run at once: `CLAUDE_CODE_MAX_CONCURRENT_SUBAGENTS`, also set through `env`.
* **Spend** of the whole query: the query option `maxBudgetUsd` in TypeScript or `max_budget_usd` in Python.

Rashid checks his versions first. This behavior holds for TypeScript SDK v0.3.219 and Python SDK v0.2.127 and later, the releases that bundle Claude Code v2.1.219 or later. On earlier releases, some limits are missing or default differently, so he upgrades before relying on them to bound a run.